**Adjusting Claude Code's new look in VS Code**

Two display preferences in the new look became configurable with Claude Code 2.1.361 (January 6, 2027). If you would rather not see the Quote and Side question popup when you select text, turn it off through `claudeCode.showSelectionActions`. To have commands and thinking already expanded from the start, use the VS Code setting `claudeCode.expandByDefault`.